**Admin question: how do I shut off dynamic workflows in Claude Code for the whole org?**

Set `disableWorkflows` to `true` in managed settings, the settings your organization deploys:

```json
{
  "disableWorkflows": true
}
```

This Boolean key turns off dynamic workflows along with the bundled workflow commands, and it applies to everybody the settings file reaches. It is accepted in user, project, local, or managed settings, and defaults to `false`.

Don't read `false` as "force workflows on." A `false` value behaves exactly as if the key were absent. In that case each person's `enableWorkflows` setting and their plan's default decide whether workflows run; that default is on, except on the Pro plan.